Counts, sums, averages, percentiles, grouping and time bucketing are the aggregations available when raw telemetry events need to be summarized rather than read one at a time. Discovering datasets, inspecting schemas and searching raw events across any time range are available alongside them. All of these are capabilities that Claude gains through the Bronto connector, which links Claude to the Bronto observability data platform and appears in the Claude marketplace.